**Running independent pieces side by side**

Before recommending a supplier, Arjun's procurement agent answers four unrelated questions about a bid, one turn after another. The waits add up, and each call pays its own time to first token, the delay before any response appears.

Subagents on the Claude API shorten this when a task splits into independent pieces. Each piece goes to a subagent, which on the Messages API is a separate request with its own `messages` array. Sent together, the pieces run in parallel, and the task waits for the slowest one. In Python, with `ask` as Arjun's function that sends one subagent request:

```python
with ThreadPoolExecutor(max_workers=len(questions)) as pool:
    pending = [pool.submit(ask, q) for q in questions]
    findings = [p.result() for p in pending]
```

The main agent then decides from `findings`. The condition is independence: no piece should depend on another's answer.